# Troubleshooting: tool arguments and `strict: true` in the Claude API

Strict tool use is the option, set with `strict: true` on a tool definition, that makes Claude's tool inputs conform to the tool's JSON Schema. These entries cover three situations around it.

## A function receives a string where it expects an integer

*Symptom:* a booking function declared with `passengers: int` is handed `passengers: "two"` or `passengers: "2"`.

*Cause:* the tool is not strict, so nothing guarantees the argument's type.

*Fix:* set `strict: true` on the tool. The response then contains `passengers: 2`. The schema guarantee applies when the stop reason, the value reporting why the response ended, is `tool_use`.

## The request is rejected after marking every tool strict

*Likely cause:* the flag was also applied to a toolset entry that does not take it. Neither `computer_toolset_20260801` (computer use) nor `browser_toolset_20260801` (browser use) accepts `strict: true`, and a request setting it on either is rejected.

*Fix:* remove the flag from those two entries.

## You are unsure whether your model supports the feature

Compare the model ID with the supported list:

- **Fable:** `claude-fable-5-2`, `claude-fable-5-1`, `claude-fable-5`
- **Mythos:** `claude-mythos-5-2`, `claude-mythos-5-1`, `claude-mythos-5`, `claude-mythos-preview`
- **Opus:** `claude-opus-5-6`, `claude-opus-5-5`, `claude-opus-5`, `claude-opus-4-8`, `claude-opus-4-7`, `claude-opus-4-6`, `claude-opus-4-5-20251101`
- **Sonnet:** `claude-sonnet-5-6`, `claude-sonnet-5-5`, `claude-sonnet-5`, `claude-sonnet-4-6`
- **Haiku:** `claude-haiku-5-5`, `claude-haiku-4-5-20251001`

Two of these IDs carry a date suffix, `claude-opus-4-5-20251101` and `claude-haiku-4-5-20251001`, so include the suffix when you compare.